**SDK-based context compaction: the second event in the ticket demo**

SDK-based context compaction (`compaction_control` in the Anthropic Python SDK, 0.74.1 or later) replaces an agent's conversation history with one summary message. In the Claude Cookbook run published November 24, 2025, the second compaction took the history from 15 messages to 1, and input per turn fell from 4,914 tokens to 2,077:

```
Turn 24: Input=  4,914 tokens | Output=  160 tokens | Messages=15 | Cumulative In=  77,152
Turn 25: Input=  2,077 tokens | Output=  496 tokens | Messages= 1 | Cumulative In=  79,229
```

The same tutorial recommended server-side compaction for Opus 4.6.